A developer at a translation agency is planning an agent that finds outdated string files, fixes them, commits the change and checks a vendor's public help page. His first draft lists a dozen helper functions he expects to write for file access, searching and shell calls.

The Claude Agent SDK, in both Python and TypeScript, already ships tools for these jobs:

- `Read`, `Edit` and `Write` read, modify and create files.
- `Glob` finds files by pattern, and `Grep` searches their content with regex.
- `Bash` runs shell commands, scripts and git operations.
- `WebSearch` searches the web, and `WebFetch` fetches and parses pages.

For his plan, `Glob` locates the string files, `Grep` finds the stale entries, `Edit` changes them, `Bash` handles the git commit, and `WebFetch` retrieves the vendor page. Claude chooses which of these to call, while his permission settings decide whether each call executes.